In-house counsel at a hotel group gets a conditional answer on an AI proposal and sees an impact assessment ahead. He would rather not describe the whole project again.

After a CONDITIONAL result, the use-case-triage skill in the ai-governance-legal plugin (anthropics/claude-for-legal) tells Claude always to end with this offer:

> "Want me to start the impact assessment now? I can run the intake questions and produce the assessment document without you needing to run a separate command."

If he says yes, Claude is to load the `aia-generation` skill and continue in the same conversation, passing along the use case description and the governance tier already determined. If he says no or doesn't respond, the triage stands as a standalone output. He can run the AI impact assessment (AIA) any time with:

```
/ai-governance-legal:aia-generation [use case]
```